In Claude Managed Agents, `system.message` names the event that carries a new system instruction into a session already in progress. The instruction takes effect on the turn where the event is sent and remains in force for all later turns. The event is needed because the agent's own `system` field cannot change during a session. It is the Managed Agents form of mid-conversation system messages, a feature available on select Claude models such as Claude Opus 5.6, Claude Sonnet 5.5 and Claude Haiku 5.5.